An agricultural-advice service likes to keep a decade of operational history, and that includes Anthropic's investigation requests and the team's replies. Its infrastructure engineer notices that these files are set to expire after about 7 years.

In Enterprise Frontier Safeguards (beta) on Claude Platform, the Amazon S3 Case bucket keeps Safety Cases (the requests), Safety Notices, and responses for 2,555 days by default. A longer period is set when you deploy the bucket's setup file:

* CloudFormation: `ReviewExpiryDays`
* Terraform: `review_expiry_days`

The number has a second effect. Once one of these files expires, or is replaced or deleted, it stays as a noncurrent version for up to that many days.

The engineer should use the parameter rather than edit lifecycle rules directly. It covers those three kinds of files; Transcripts of flagged messages expire after up to 30 days and need copying to other storage.